`GET /v1/skills/{skill_id}` on the Claude API, called without the `skills-2025-10-02` beta header, returns a 400 error for an Agent Skill whose versions were all deleted under that beta, because the Skill has no current version to return. List responses leave the Skill out as well. Both effects last until a version is uploaded to it, and deleting the Skill remains possible in the meantime.